Two practices improve a draft from Claude Cowork, such as a Voice of Customer brief. The first is adding an example to match: drop a document you like into the working folder, and Claude follows its structure and voice. The second is asking Claude to flag uncertainty by adding "flag anything you're not confident about" to the prompt, which shows you where to look first during review.